Every night a public library's PHP script asks Claude to tag new catalogue entries, pausing a fixed time between calls because the developer can't tell how close it is to a rate limit.

The response headers carry that information. In the Claude API PHP SDK, `->raw` returns the HTTP response, and `getHeaderLine()` reads a header from it. The raw method takes one array of camelCase keys rather than named arguments:

```php
$response = $client->messages->raw->create([
    'model' => 'claude-opus-5-6',
    'maxTokens' => 1024,
    'messages' => [['role' => 'user', 'content' => 'Suggest tags for a book on tide pools.']],
]);

$remaining = $response->getHeaderLine('anthropic-ratelimit-requests-remaining');
$reset = $response->getHeaderLine('anthropic-ratelimit-tokens-reset');
$message = $response->parse();
```

The script can pace itself from these values. When a call ends in an error, the headers are read from the caught exception instead, through `$e->response`.